**What happens to billing once a connection ends**

Ending a `billing:attribution` connection in Claude Platform OAuth, for example through the revocation endpoint, has two effects on the app. The tokens issued for that connection no longer work. The Claude API also refuses requests that would bill that customer's Claude organization, and the refusal carries `user_profile_billing_not_authorized`. Claude Platform OAuth is a beta service, so this behavior can change.